**`./workshop breakout sre-agent`**

This command starts the SRE / Incident Response Agent breakout of Anthropic's `agent-sdk-workshop` repository. It is run from the root of the repository:

```bash
./workshop breakout sre-agent
```

The breakout that it launches is an exercise in building an on-call assistant, which investigates production alerts, correlates metrics with deploys and walks through runbooks using mock data about a checkout service.